**Q: My C# code rewrites history entries using a `with` expression on `MessageParam` and branches on `Role.Assistant`. Neither builds on `Anthropic` v13. Did those properties go away?**

They're still there, but read-only. In v13 of the Claude C# SDK (API version `2026-10-21`), `MessageParam` is a union of per-role classes. You can read `Role` and `Content` on it but not set them, so apply `with` to the role's class. To get that class, use `TryPickUser`, `TryPickAssistant`, `TryPickSystem`, `Switch`, or `Match`.

`Role` now holds a `MessageParamRole`, or a `BetaMessageParamRole` in beta:

```csharp
// Before
if (message.Role.Value() == Role.Assistant) { }

// After
if (message.Role.Value() == MessageParamRole.Assistant) { }
```

One warning for beta code: `BetaMessageParam.Content` can be `null`, because `Content` is optional on `BetaSystemMessageParam`. Check for that before you use it.